Tomorrow a menu-translation service for restaurants moves to a cheaper Claude model tier. The pull request changes the model name and leaves the rest of the request untouched, on the assumption that every Claude model accepts the same settings.

That assumption needs checking before the merge. The developer should confirm which parameters and effort levels the target model supports. The check includes the `thinking` configuration that the current code sends to the Claude API, because the target model may reject it.

Effort needs the same care, since the default level and the supported range vary by model. After the move, effort is reset to the new tier's default and swept down from there against the project's eval. If the target tier has no `effort` support, it is evaluated at its single default only.